The setup guide for a bird-feeder camera project needs a line telling contributors how to get a terminal tool for sending test prompts to Claude. The maintainer uses a Mac, but several contributors run Linux, and she wants as few branches in the instructions as possible.

That tool is the `ant` CLI from Claude Platform. On macOS there is a Homebrew route and an install-script route.

Homebrew, for macOS:

```bash
brew install anthropics/tap/ant
```

The install script, for macOS, Linux and Windows Subsystem for Linux (WSL):

```bash
curl -fsSL https://platform.claude.com/install/ant.sh | sh
```

Since the script covers Macs, Linux machines and WSL alike, she makes it the main instruction and lists the Homebrew command as an option for Mac users who already manage their tools that way. With the CLI installed, a contributor can sign in using `ant auth login` and send a request to the Claude API using `ant messages create`.